**Letting users decide whether Claude reads their past chats**

*Some of our people like Claude pulling from old chats, and others don't. Can each person choose in Claude Desktop on third-party (3P)?*

They can if you leave `mcp__session_info__list_sessions`, `mcp__session_info__read_transcript`, and `mcp__session_info__conversation_search` out of `disabledBuiltinTools`. In Claude Desktop 19.56994.0 or later, a user then opens **Settings > Your Claude** and turns off **Search and reference chats**. That stops both the search and the list of tasks in that user's chats and tasks.

Two things remain. In 20.12914.0 or later, Claude in a project thread can still read the thread's project chat and its other threads. In 20.3155.0 or later, Claude in a chat can still open and change other sessions' live artifacts, designs, and slide decks.